**Interpreting a `marketplace_validate_source_not_checked` warning**

Seeing `marketplace_validate_source_not_checked` on a plugin tells you that validation did not look at that plugin's source. The marketplace validation endpoints of the Claude Enterprise Plugins API, `validate_repository` and `validate_archive`, do not fetch plugin sources on hosts other than GitHub, and a plugin with such a source normally receives this warning. The check is deferred: it takes place when the marketplace really synchronizes. Since warnings do not turn `valid` to `false`, a report can be valid while containing this code.